An IT administrator at a regional bank of food pantries, Odile, wants every volunteer coordinator's assistant to share the same intake procedures. Asking each person to copy folders into a home directory has already led to mismatched versions.

She raises it with the developer of the assistant, which supports Agent Skills, the open standard where a skill is a directory holding a `SKILL.md` file. Most locally-running agents scan a project-level scope (relative to the working directory) and a user-level scope (relative to the home directory), but those are not the only possibilities. An agent can also have organization-wide skills deployed by an admin, or skills bundled with the agent itself.

The right set of scopes depends on the agent's deployment model. For Odile's case, the developer can add an organization-wide scope that she deploys to, or bundle the intake skill with the assistant.